The session event stream endpoint of Claude Managed Agents gained opt-in event deltas on June 30, 2026. A client enabled them by adding the `event_deltas[]` query parameter to this request:

```
GET /v1/sessions/{session_id}/events/stream
```

With the parameter set, the stream delivered `event_start` and `event_delta` events, which previewed the text of an agent message while it was being generated. The complete message followed later as an `agent.message` event.